**How do I get a workflow run moving again? The agent is back to `active` on our self-hosted Claude Managed Agents server, and the run has a time limit that worries me.**

Send the run's session a message that asks the agent to resume the run. Unpausing the agent doesn't do that for you: workflow runs that paused along with the agent stay paused.

The worry about the limit is justified. Time that a run spends paused counts toward its time limit, so a long pause uses up part of it. If the run ends after you unpause, such as by reaching that limit, the agent can start a turn with no message from you.